**`predecessor_missing` and `predecessor_reordered`**

These are kinds of the chain check in the Claude API's preserved thinking, where each `thinking` block's `signature` records the previous thinking block. They appear when a block is removed from the middle or blocks are re-ordered while the rest of the prefix is intact. The diagnosis header reads, for example:

```
kind=predecessor_missing; pattern=not_applicable
```

Keep the replayed thinking blocks a contiguous window of the original sequence, dropping from the front or the back and never the middle. Make any forced strip deterministic and recorded so that it replays identically.